**Two Themes Compared: Data Work and Legacy Modernization in "Claude Code in Financial Services"**

The full title of Anthropic's on-demand webinar, "Claude Code in Financial Services: From Analyzing Data to Modernizing Legacy Systems," names two kinds of work. Anthropic's technical leaders and its internal finance team cover both as part of a deep dive into how Claude Code transforms financial services development workflows.

| | Analyzing data | Modernizing legacy systems |
|---|---|---|
| Learning topic | Financial services best practices | Legacy code modernization |
| What the topic covers | Workflows for trading data analysis, risk modeling, and regulatory compliance | Practical approaches to COBOL-to-cloud migrations and mainframe modernization |
| Related live demonstrations | Analyzing massive trading datasets and creating forecasts | Migrating legacy COBOL systems to the cloud |

On the data side, the best practices are organized as workflows for three tasks. One is the analysis of trading data, a second is risk modeling, and the third is regulatory compliance. Trading data also features in the live demonstrations, where the webinar shows how to analyze massive trading datasets. Forecast creation is another real-world application that is demonstrated live.

On the legacy side, the subject is existing code and the systems that run it. A COBOL-to-cloud migration moves a legacy system written in the COBOL language to the cloud, and the webinar treats it in two ways: it covers practical approaches to such migrations, and it demonstrates one of these tasks live. Mainframe modernization is the other subject of this portion of the webinar.